**I want to set a token cap for fetched pages now on self-hosted Claude Managed Agents, but keep web access off until next quarter. Is it safe to add only the cap?**

Adding only the cap turns web access on. `web_tools.enabled` (`CMA_WEB_TOOLS__ENABLED`) decides whether agents can use the `web_search` and `web_fetch` tools. Its default is `false`, but it becomes `true` once any other `web_tools` setting is present. The cap you mean, `web_tools.max_content_tokens` (`CMA_WEB_TOOLS__MAX_CONTENT_TOKENS`), is one of those settings. It has no default value, and it limits how many tokens of one fetched page `web_fetch` returns to the model. If you stage the cap early, don't rely on the default: write `web_tools.enabled` as `false` yourself.